Sana from Workday, according to its Claude marketplace listing, is a connector that lets employees handle several Workday tasks without leaving Claude. The listing names these: checking pay or time off, finding policy answers, submitting expenses and managing supported approvals. It attaches a condition, which is that the capabilities available depend on the organization's entitlements and configuration, so the full list may not apply in every organization.